Matillion planned, at the time of Anthropic's case study, to expand Maia, its Claude-powered AI assistant, to capture semantic information from data catalogs, existing pipelines and documentation. The goal was domain expertise about each customer's data landscape and business terminology, such as which revenue fields are the true source of truth in a given business context. Julian Wiffen, Chief of AI and Data Science at Matillion, said: "Capturing these types of semantic detail and having Maia use them efficiently is our next challenge." He added, "Anthropic's models will be key to that."